**What Claude Code hooks could return after July 2025**

To display warnings and context, a Claude Code hook gained a dedicated JSON output field on July 30, 2025, in version 1.0.64; its name is `systemMessage`. Supplying extra context from the UserPromptSubmit hook had been possible since July 23, 2025, when version 1.0.59 let that hook's advanced JSON output include `additionalContext`. Release 1.0.59 also opened permission outcomes, "ask" among them, to hooks under the name PermissionDecision.